The template in the morning-note skill (anthropics/financial-services, earnings-reviewer plugin) is meant to be readable in 2 minutes. It opens with a header giving the date, the analyst's name and the sector coverage. Four parts follow in order: Top Call, Overnight/Pre-Market Developments, Key Events Today and Trade Ideas. The last of these is marked "if any", so it appears only when there are ideas to present.